A developer at a veterinary-clinic software company is writing a small command-line tool to manage the clinic assistants that the team runs on Claude. She has mapped commands for adding, viewing and editing an assistant to HTTP calls, but she cannot find a route for her planned `remove` command.

In Managed Agents on Claude Platform, each assistant is an agent: a persisted, versioned object that holds the model, system prompt, tools, MCP servers and skills. Five endpoints manage agents:

| Operation | Request |
|---|---|
| Create | `POST /v1/agents` |
| List | `GET /v1/agents` |
| Get | `GET /v1/agents/{id}` |
| Update | `POST /v1/agents/{id}` |
| Archive | `POST /v1/agents/{id}/archive` |

Editing uses `POST` on the agent's own path. No route fits `remove`, since agents have no delete operation. The closest call is archive, which is permanent: the agent becomes read-only, new sessions cannot reference it, and it cannot be unarchived.